**Q: I assume configure-codacy-cloud has to run analysis locally before it can adjust anything. Correct?**

It does not. The configure-codacy-cloud skill, included in the Codacy plugin for Claude Code, works without local analysis. Its marketplace listing says it tunes the configuration of an existing Codacy Cloud repository directly on the cloud. To do that, the skill imports the current config, suggests higher-signal tools and patterns, and reanalyzes. Note the condition: it is described for a repository that already exists on Codacy Cloud. If local static analysis is what you want, the same plugin offers codacy-analysis-cli, which runs it on repositories or specific files.